**Q: Our monitoring platform only ingests its own proprietary format. Can Claude Desktop still send telemetry to it?**

Not directly. In Claude Desktop on 3P, where the app runs inference through your own third-party provider, telemetry for monitoring and audit leaves through OpenTelemetry export. Whatever receives it must accept OTLP (the OpenTelemetry protocol) over HTTP in both protobuf and JSON. Supporting just one of the two encodings isn't enough.

For a platform that takes only its own format, run an OpenTelemetry Collector in between. Claude Desktop exports to the Collector, and the Collector forwards the data to your monitoring platform.